A unit economics analysis needs a target and data to work from, and the private-equity plugin in Anthropic's Claude for Financial Services repository (`anthropics/financial-services`) lets the user supply that input as a command argument. A company name works, and so does a path to data, as the argument hint "[company name or path to data]" indicates. When a company or file comes with the request, Claude is instructed to use it. Without one, the instruction is to ask the user which target to analyze and what data is available. These rules belong to the `unit-economics` slash command.